**Reports tag (Zoom Team Chat API)**

Reports is a tag, a group of related operations, in the Zoom Team Chat API. It contains two operations, both GET requests under `/report/chat`. `reportChatSessions` gets chat sessions reports. `reportChatMessages` gets chat message reports and takes a `{sessionId}` in its path. The Zoom plugin's Team Chat reference lists the pair as follows.

```
GET /report/chat/sessions              reportChatSessions
GET /report/chat/sessions/{sessionId}  reportChatMessages
```